**How Claude Code's keybindings file is organized**

Claude Code reads custom keyboard shortcuts from one JSON file, `~/.claude/keybindings.json`. The `/keybindings` command creates the file if it is missing and opens it if it exists. Claude Code detects edits on its own and applies them, so changing a shortcut needs no restart.

The file is an object whose main field is `bindings`, an array of blocks. Each block has two parts: a `context`, which says where in the interface the block applies, and its own `bindings` map from keystrokes to actions. Two optional fields can sit beside the array. `$schema` holds a JSON Schema URL that gives editors autocompletion, and `$docs` holds a documentation URL.

```json
{
  "$schema": "https://www.schemastore.org/claude-code-keybindings.json",
  "$docs": "https://code.claude.com/docs/en/keybindings",
  "bindings": [
    { "context": "Chat", "bindings": { "ctrl+e": "chat:externalEditor" } }
  ]
}
```

An action is the thing a key does, and its name has the form `namespace:action`. `chat:submit` sends a message, and `app:toggleTodos` shows the task list. The actions on offer depend on the context, since each context has its own set.

Eight contexts cover the core of a session. `Global` applies everywhere in the app, while `Chat` is limited to the main chat input area. `Autocomplete` is active while the autocomplete menu is open. `Confirmation` covers permission and confirmation dialogs, and `PermissionPrompt` covers a permission prompt that you can report as unwanted or a `Blocked by auto mode` prompt. `Task` applies while a task is running in the foreground. `Transcript` is the transcript viewer, and `HistorySearch` is the history search mode opened with Ctrl+R.